**Unity's Official Plugin for Claude Code**

Unity has an official plugin for Claude Code, and it is listed on the Claude marketplace at claude.com/marketplace/plugins/unity under the name Unity. What the plugin ships is a curated set of skills, aimed at three broad purposes: game development, monetization, and performance optimization.

The listing also names the specific subjects that the skills cover. There are six of them:

1. UI, or user interface work, with two systems named explicitly, uGUI and UI Toolkit
2. 2D and tilemaps
3. In-app purchases
4. Localization
5. Multiplayer
6. Shader Graph

These two lists describe the same set of skills at different levels of detail. The three purposes say what the plugin is for in general terms, while the six subjects say which parts of a Unity project the skills address. A reader who wants to know whether the plugin deals with interface work finds the answer in the second list, where both uGUI and UI Toolkit appear rather than only one of the two.

Loading is automatic. According to the listing, the skills load when a user works on a Unity project in Claude Code. That statement carries two conditions: the tool in use is Claude Code, and the project being worked on is a Unity project.